**My tools return clean data, yet Claude Sonnet 5.5 keeps flagging possible prompt injection. What else could set that off?**

Check what your harness places immediately after tool results. Claude Sonnet 5.5 is trained to distrust instructions smuggled in through content it reads, and three common designs put text in that suspicious position:

- a token countdown added after every tool result
- messages that users send partway through a multistep turn
- instructions or context that the harness adds after the results on each step

Countdowns and per-step instructions can appear on every single tool call. An occasional one-turn reminder, such as a nudge to update the user after a long silence, shows up far less often. Should a reminder of yours still provoke the reaction, reduce how often you send it.